**Q: My script worked all week and now every call fails with something about my balance. What is this?**

If the text matches the following, your Claude Console organization's credit balance is exhausted:

```text
Your credit balance is too low to access the Anthropic API. Please go to Plans & Billing to upgrade or purchase credits.
```

Claude API requests return this message when the balance is used up. If you've been running on the monthly API credits from a Claude Max, Ultra, or Team plan and hold no other credits, requests remain stopped until the next monthly credits arrive. To resume sooner, purchase credits or turn on auto-reload on the Console's Billing page at `platform.claude.com/spending/billing`.